Switching to the parent company's key seemed like the obvious fix. A developer at a bookstore group was getting 404 when asking for one subsidiary's Claude security results, and assumed that the key lacked reach. The parent's key got the same 404.

The Compliance API's Security posture results endpoint returns 404 while an organization's Security posture page is turned off, and a key for the parent organization is no exception. The 404 lasts until the page is turned on, so the page's state is worth checking first.

A 404 does not prove that the page is off, though. For some organizations, the endpoint returns 404 even when the page has not been turned off and all three availability conditions hold: Claude Enterprise, Security posture available to the organization, and the Compliance API enabled on the parent. The job should record "no results" and continue.